After finishing the lesson "Prompts in the client", a learner in Claude Academy's course "Introduction to Model Context Protocol" reaches a quiz listed at 5 minutes. One lesson, "MCP review", still follows it. The course on the Model Context Protocol (MCP) has no other quiz, and this single one is named "Final assessment on MCP".